A junior analyst has the quarter's return for a client's portfolio, but his senior partner sends the draft back with one comment: the number is there, and the reason behind it is missing.

Performance attribution, which means tracing a return to its causes, is built into the `client-review` skill in the `meeting-prep-agent` plugin of Anthropic's `anthropics/financial-services` GitHub repository. Within its Portfolio Performance step, the skill has Claude work through three prompts. The first asks which asset classes or positions drove returns. The second lists the top 3 contributors and the top 3 detractors, meaning the holdings that helped most and those that hurt most. The third asks whether any single position had an outsized impact.

These findings fit the portfolio performance slot of the skill's meeting agenda, which poses the questions "How did we do? Why?"